Materials aligned with teaching standards, and accurate assessments that teachers could actually use, are what ClassDojo says it got from Claude (version unnamed). The company prioritized consistency and accuracy in its evaluation because it cannot have hallucinations or factually wrong output, above all in areas like math, where it treats precision as non-negotiable. These statements in Anthropic's case study come from ClassDojo's Head of Product, Tom Pryor.